**Q: Surely Slack's own early research showed that if you keep all your chat history, it builds up into company knowledge by itself?**

It showed the opposite, according to Jaime DeLanghe, Slack's Chief Product Officer. She told Anthropic: "I have so many research papers from the early days at Slack that showed that, actually, no, conversation doesn't turn into knowledge." People wish it did, she said, but it is really a lot of stuff that "just hangs out there and people still have to repeat themselves." Anthropic's article on Slack's human-agent teams calls this conversation the "exhaust" of people working together. It says that making sense of all that exhaust simply wasn't humanly possible, and that it is now an agent's job.